**Decision guide: picking a skill in AI Search & SERP by Automations.app**

Automations.app's AI Search & SERP plugin, found on the Claude marketplace, packages 12 skills that its listing describes as independent. Their combined scope runs from observations of AI search answers and SERPs (search engine results pages) to query panels, citations, brand visibility, locale, volatility, competitor evidence, attribution and structured reporting. The questions below match three of the skills to the jobs that the listing gives them.

**"What kind of result is this?"**
Choose `ai-search-surface-inventory`. A surface here is a form in which a search result or answer is shown, and this skill sorts AI search and answer surfaces into types. It distinguishes a generated answer from an ordinary snippet, and it also separates cited sources, linked references and conversational follow-ups.

**"Do this answer's sources support what it says?"**
Choose `ai-answer-evidence-review`. It works on an AI answer that has already been captured, auditing how well the claims align with the visible sources, what the citation status is, and what uncertainty exists. The skill does not take generated text to be verified fact.

**"How does appearing in AI answers compare with traffic and conversions?"**
Choose `ai-search-referral-attribution`. Visibility in AI answers is evaluated separately from observable referrals, organic visits and conversions. The evaluation uses clear attribution windows, which are the periods within which an outcome is credited to an earlier event. It also comes with caveats about the denominator, the total behind a rate or share, and about missing sources.